Claude's memory tool has two data handling statuses on Claude Platform, and they are worded differently. Under HIPAA the status is simply "Eligible", with no further details attached, which makes the tool eligible for HIPAA readiness. Under zero data retention (ZDR) the status is also eligible, but it adds that restrictions apply to Covered Models. The memory tool is the client-side tool through which Claude stores files in one conversation and retrieves them in another.